**How to list a tunnel's certificates with the Anthropic Terraform provider**

The Anthropic Terraform provider manages an Anthropic organization and Claude Managed Agents resources as code. It is public beta software, so later breaking changes may require updates to a configuration. Among its data sources is `anthropic_beta_tunnel_certificates`, which lists the certificates registered against a tunnel.

1. Find the ID of the tunnel. Tunnel IDs have the form `tnl_...`.
2. Declare the data source and pass that ID as `tunnel_id`. This string is the only argument that the data source requires.

```hcl
data "anthropic_beta_tunnel_certificates" "current" {
  tunnel_id = "tnl_..."
}
```

3. Decide whether archived certificates belong in the list. The optional boolean `include_archived` defaults to false, so the block above leaves them out. Setting it to true brings them in.
4. Decide whether to cap the number of results. The optional number `max_items` is the maximum number of items to fetch. When it is unset or 0, the data source fetches all items.

A version that includes archived certificates and fetches no more than ten looks like this:

```hcl
data "anthropic_beta_tunnel_certificates" "with_archived" {
  tunnel_id        = "tnl_..."
  include_archived = true
  max_items        = 10
}
```

5. Read the results from `items`. This attribute list is read-only: the data source fills it with the certificates that it returns, and the configuration does not set it.

In both blocks, `tnl_...` stands in for a real tunnel ID and has to be replaced.